**Could you show me real settings JSON? I want Claude to see only the name of my `legacy-context` skill, and I want `deploy` gone completely.**

Add a `skillOverrides` object to your Claude Code settings:

```json
{
  "skillOverrides": {
    "legacy-context": "name-only",
    "deploy": "off"
  }
}
```

The `"name-only"` value collapses `legacy-context` so that Claude is shown its name without the description, and the skill remains in your `/` menu. The `"off"` value turns `deploy` off entirely, hiding it from Claude and from the menu. Skills that you leave out of the object are treated as `"on"`. Entries here don't affect skills from plugins installed from a marketplace.